Artifact updates in Claude Code were changed in version 2.1.323 (November 12, 2026) to ask first in two situations. One is when people outside your organization can see the artifact. The other is when Claude can't check who is able to see it. An allow rule does not remove the question: Claude Code asks in both situations even when such a rule is in place.